If Claude Code's native binary never downloaded during a package-manager install, rerunning the `install.cjs` install script accomplishes nothing: there is no binary for it to place, and Claude Code has no JavaScript version to fall back on. An optional dependency is the binary's only delivery route, so look for whatever switched those dependencies off. In npm that is `--omit=optional`, in pnpm `--no-optional`, in yarn `--ignore-optional`, and in `.npmrc` the line `optional=false`. Once these are gone, install `@anthropic-ai/claude-code` again.